**Before leaving an agent alone**

Gareth, the only developer at a small publishing company, wants Claude Code to work through a backlog of dependency updates while he is away from his desk. His plan is to describe the job and walk off. The repository has a build script, but he has never pointed Claude to it.

One piece has to come first: a verification loop. That means giving Claude a check it can run, such as a test suite, a build, or a screenshot comparison, so it iterates until the check passes.

In Claude Code, a verification loop is the prerequisite for `/goal`, unattended runs, and dynamic workflows. Without one, the only thing deciding that the agent is finished is the agent itself. Gareth should name his build script as the check before starting any of the three.